**Q: What happens if someone asks my AWS help bot something totally unrelated, like a recipe? Do I need to write a rule for each off-topic subject? It runs on Claude through Amazon Bedrock.**

You don't need to anticipate each subject, because a role-based system prompt also handles off-topic requests. A system prompt is the text, passed in the `system` parameter of the Amazon Bedrock `converse` call, that tells Claude what role to play. Consider this one:

"You are an AWS cloud support specialist. Your job is to answer user queries related to cloud hosting services on AWS."

With that prompt active, a user who writes "Give me a bread recipe" gets a polite refusal, and Claude stays in character as the support specialist. The prompt says nothing about recipes; the behavior follows from the constraints of the role.